Web search + code execution is a good fit on Claude Platform when a question demands up-to-date information and also nontrivial computation over that information. An example is "compare this quarter's earnings across the top five cloud providers." The flow typically begins with a search and continues with running code. A further search is optional, for cases where the first pass surfaced a gap.